When several transaction tags all post to the same account in a Tres Finance organization's chart of accounts, they are meant to form a single ERP rule carrying multiple tags, even if the tags serve different purposes. The target account decides the grouping. The first proposal that the user sees is also meant to be the smallest, most consolidated rule set. Both points are consolidation principles given to Claude in Step 5 of `tres-erp-rule-suggestions`, a skill in the TRES Finance plugin for Claude Code.